**Who at our company can make a new Claude Tag Bundle, and where do they go to get rid of one?**

Two roles can do it: organization owners and Claude Tag admins. They can create a Bundle, which is a named set of access for Claude in Slack, in claude.ai. Deletion is tied to the same place, because claude.ai is the only place where they can delete one.

Don't confuse deleting with detaching. The Claude Tag API, in beta for Claude Enterprise organizations only, can detach a Bundle from a Slack channel or workspace, but that removes a single attachment. To remove the Bundle itself, an owner or Claude Tag admin has to do it in claude.ai.